**Do long Claude chats always end in a length limit error?**

*I've always assumed I have to restart every long conversation before it fills up, or lose the early parts. Still true?*

Not if you're on a paid Claude plan with code execution enabled. Under those two conditions, Claude manages long conversations automatically: as the chat approaches its context limits, it summarizes the earlier messages. As a result, most users will seldom see a length limit error in normal use. Summarizing doesn't discard the earlier material either. Your full chat history is preserved, and Claude can still reference it afterward. The error remains possible in rare cases, such as a very large first message.